# Support thread: two developers, one missing from the key report

**Admin:** We run a Claude Console organization. Ana and Tom both use Claude Code with their Console accounts. In the Usage and Cost Analytics API (beta), my report filters on `api_key_ids[]`. Ana's usage is there under a key she says she never made, and Tom's is absent.

**Support:** Both results fit how sign-in works. Claude Code can create an API key when a member signs in. That key is stored in the Claude Code workspace, and its ID goes into `api_key_id`, which accounts for Ana. If Tom signed in without an API key, his `api_key_id` is `null` and no key ID will match him.

**Admin:** Can I keep the filter and still see him?

**Support:** Add an empty entry, which includes usage that has no key:

```text
api_key_ids[]=apikey_01Rj2N8SVvo6BePZj99NhmiT&api_key_ids[]=&group_by[]=actor
```

Values of a single filter are joined with OR, so this matches that key or no key. You repeat the parameter once per value, up to 100 values. A second, different filter would narrow the result, because separate filters are joined with AND.

**Admin:** Will the empty entry add only Tom?

**Support:** No. It also covers requests made from the Claude Console, requests using a Workload Identity Federation token, and Claude Managed Agents usage attributed to an Anthropic-managed service account. That is why the query groups by `actor`, the identity each request is attributed to.

**Admin:** What is the simplest per-person view?

**Support:** Group by `actor` and drop the key filter. The member is the actor for Claude Code however they signed in, and filters are independent of grouping.